In Claude Platform OAuth (beta), the client assertion serves as a Linked billing app's proof of origin toward `auth.claude.com`, Anthropic's authorization server. It takes the form of a JWT that the developer's own identity provider issues to the app's back end. Its weakness is interception: whoever captures it can use it up to the moment of expiry. For that reason the developer keeps its lifetime brief and inside the issuer's maximum lifetime, which is 1 hour by default.